In a team chat, someone announces that the mid-tier Claude model at medium effort "won" for their genealogy app, which transcribes handwritten parish records through the Claude API. It beat another model-and-effort pairing by four points, and each pairing, or cell, was run through the eval once.

That gap cannot name a winner. Sampling alone can shift a single eval pass by several points, and one recorded small-set example moved about 8 points, ±6 across repeats. A four-point lead could vanish or reverse on a rerun. One pass yields a pass/fail reading: whether the cell cleared the quality floor, the minimum score the app accepts. The team should log both cells that way, then repeat runs of their current configuration to learn how much their own eval swings, since the recorded figures come from a different eval.